The first result of a tool call is the `tool_result` block in the `user` message that directly follows the call, and on the Messages API it settles whether the call is async. If that block has `status: "running"`, the call is an async call, and its outcome can arrive in a later message. If it doesn't, the block is a final result and the call is over. Async calls need Claude Opus 4.8 or a newer model, the wait tool declared in `tools`, and a custom tool that the request defines.

```json
{ "role": "user", "content": [
  { "type": "tool_result", "tool_use_id": "toolu_01", "content": "Started the build.", "status": "running" }
] }
```